A developer at a furniture warehouse connected an inventory system to his Python agent through an MCP server. He wants his check to run before every stock update, but filtering on the bare action name `update_stock` is not how MCP tools are addressed.

In the Claude Agent SDK, a hook is a callback that runs on an agent event, and its matcher is a pattern tested against the tool name for tool hooks. MCP tools use the pattern `mcp__<server>__<action>`. The server part is the key used in the `mcpServers` configuration, spelled according to the MCP tool naming convention. His server's key is `inventory`, so he registers his own `check_stock_update` callback like this:

```python
options = ClaudeAgentOptions(
    hooks={
        "PreToolUse": [
            HookMatcher(
                matcher="mcp__inventory__update_stock",
                hooks=[check_stock_update],
            )
        ]
    }
)
```

The MCP server configuration is omitted here. Both separators in the pattern are double underscores.